**Q: I'm new to administering our Claude Enterprise account and I'm still working out what's switched on and what costs extra. Do smart reports run automatically, and will we pay for them?**

Smart reports don't start out enabled. In Claude Enterprise they are off by default. On cost, each organization can run up to 10 reports a month at no charge. Note that this allowance is stated per organization, not per team or per admin. A smart report shows what a team gets done with Claude and what it costs, and you produce one by picking a team, a date range, and the products to include.